# Briefing: version changes in the Zoom Contact Center Android SDK

**Subject.** The Zoom plugin, a partner-built Claude plugin in the GitHub repository anthropics/knowledge-work-plugins, carries a contact-center skill. One of that skill's files is an Android reference map, which indexes the Zoom Contact Center Android SDK and closes with deprecation notes.

**Where the map points.** Its primary reference is the page at https://marketplacefront.zoom.us/sdk/contact/android/index.html. For deprecations it points elsewhere, to a file named `deprecated.html`, and it advises reviewing that file in each SDK version package.

**What the map asks code to do.** The second deprecation note reads: "Keep runtime guards for enum/value additions and optional callbacks." A runtime guard is a check made while the app is running. The note names two things to guard for, which are additions to enums or values, and callbacks that are optional.

**Which enums the map names.** An enum is a type with a set of named values, and the map lists five of them:

- `ZoomCCIInterfaceType`
- `ClientEvent`
- `IMStatus`
- `CCServerType`
- `VideoPreviewOption`

The first name is spelled with two capital I's in a row. A text search for a version with one I would not match the name as the map writes it.

**Applying the advice.** A team moving an Android app to another SDK version would open the `deprecated.html` in that version's package. It would also leave in place its guards around enums such as `ClientEvent` or `IMStatus` and around optional callbacks.